**Managed Postgres failover takes a few minutes. How do I keep Claude apps gateway replicas in rotation during it?**

Set a readiness grace period with `store.readiness_grace_seconds`, using a value longer than the failover takes, such as `300`. The `/readyz` endpoint then keeps reporting ready for up to that long after the store stops answering, so signed-in developers keep working. Don't pad the number: with spend limits on and the default fail-open behavior, requests through a replica that stays ready are unmetered until Postgres recovers, so use the lowest value that covers your failover. If you have set `enforcement.fail_closed_on_error: true`, inference is refused with a `429` during the outage regardless. The gateway server needs Claude Code v2.1.282 or later.